**`_role()`, `_content()`, and `_additionalProperties()` in the Claude API Java SDK v3**

`_role()`, `_content()`, and `_additionalProperties()` are defined on the per-role message classes in v3, not on `MessageParam`, where v2 had them. `MessageParam` is now a union of `UserMessageParam`, `AssistantMessageParam`, and `SystemMessageParam`, so reach the right class first. `asUser()`, `asAssistant()`, and `asSystem()` each return the class for one role:

```java
// message is a MessageParam for a user turn
message.asUser()._content();
```